**Pairing session: chasing `invalid_scope`**

Mira and Tomas are debugging Linked billing, the beta Claude Platform OAuth feature that lets customers pay for Claude usage through their own Claude organizations. They want to give an early customer tokens of their own.

**Tomas:** `auth.claude.com` refuses our pushed authorization request, the one that lists the scopes to approve. It says `invalid_scope`.

**Mira:** Read me the scopes.

**Tomas:** `org:billing_attribution offline_access`. This customer approved only the old scope, so I appended the refresh token one.

**Mira:** That pairing explains it. The deprecated `org:billing_attribution` is refused whenever `offline_access` or `billing:attribution` travels with it.

**Tomas:** Should I delete the old scope from the app?

**Mira:** Not as a debugging move. Take it off the **Permissions** tab and it's gone for good, with no way to add it back. The fault is in the request.

**Tomas:** What do I send?

**Mira:** Exactly `billing:attribution offline_access`, and the customer approves again. The app has to be ready first. Start on the **Permissions** tab in the Claude Console: under **Billing**, turn on `billing:attribution`, then turn on **Offline access**. A request for a scope that the app lacks also gets `invalid_scope`.

**Tomas:** Both are on now. Anything else?

**Mira:** The app needs a default workspace before the approval. Requests with a customer's own access token run there.

**Tomas:** It has one. I fixed the scopes and still got the same error.

**Mira:** You changed the permissions a minute ago. The change takes a few minutes to reach `auth.claude.com`, so wait and send the request again.